**Comparing the Claude models as Anthropic's orchestration webinar positioned them**

Choosing the right model for the right task on the Claude Platform is one of the learning goals of Anthropic's webinar "Building on the Claude Platform: Claude Fable 5 and model orchestration patterns." The webinar said that the Claude lineup was wider than it had ever been, and it gave each of four models a purpose. It also assigned the model families roles in its advisor and orchestrator strategies, which are ways of splitting a job between a model that directs and models that carry out the work.

| Model | Purpose given in the webinar | Family's role in the advisor and orchestrator strategies |
|---|---|---|
| Fable 5 | Frontier reasoning and long-horizon agentic work | Plans and delegates |
| Opus 4.8 | Everyday complex tasks | Plans and delegates |
| Sonnet 5 | Workhorse default | Executes |
| Haiku | Speed and scale | Executes |

The third column divides the lineup into two pairs. Planning and delegation go to Fable or Opus, and execution goes to Sonnet and Haiku. The webinar treats this as a split to apply in the right circumstances, and it teaches when Fable or Opus should take the planning role. Haiku is named without a version number, unlike the other three.

Model choice sits alongside a separate topic in the same session, which is cost management. Anthropic lists four means of managing cost that the webinar covers: effort levels, prompt caching, batch processing, and task budgets.